**What an LLM gateway must forward for Claude Code's deferred MCP tools**

A gateway that sits in front of Claude Code should pass through three things: the `anthropic-beta` header, `defer_loading` fields on tools, and `tool_reference` blocks. Claude Code sends those fields and blocks because it defers MCP tools by default behind a gateway. Versions earlier than v2.1.304 left deferral off there until `ENABLE_TOOL_SEARCH` was `true`, `auto`, or `auto:N`. The feature involved is MCP tool search, and this setup applies whenever `ANTHROPIC_BASE_URL` names a gateway.